The internal communications lead at a cinema chain needs to announce new shift rules to projection staff only, on Monday rather than today. He also wants to know how employees reacted to last month's announcement about uniforms.

Since the chain runs on Oneteam, the feed and messaging features of Oneteam's Claude connector cover both jobs. Claude can publish or schedule organisation messages, either to everyone or to a targeted audience, so the shift notice can be scheduled and aimed at one group. Claude can also read the social feed and search it, then pull the comments and replies on any post to analyze how people responded. The connector's tools include `create_organisation_message`, `get_feed_messages` and `get_message_comments`.

He could ask Claude to search the feed for the uniform post, pull its comments and replies, and analyze the reaction before he finalises Monday's message.